Following a weekend firewall change, a florist's order-confirmation writer can no longer reach Claude. The token's contents match the configuration, so the developer suspects that Anthropic cannot get the public keys that verify its signature.

Those keys form the JWKS, and Workload Identity Federation (WIF) obtains them according to the issuer's `jwks.type`. Each mode has its own test.

For `discovery`, fetch this document over public HTTPS on port 443 and confirm that its `jwks_uri` resolves:

```text
<jwks.discovery_base or issuer_url>/.well-known/openid-configuration
```

For `explicit_url`, fetch the configured JWKS URL directly. For `inline`, Anthropic makes no outbound request, so the check is whether the issuer's signing key has rotated since the keys were registered.

A reachable endpoint can still fail briefly. If the issuer rotated its key and began signing with it immediately, exchanges can fail for up to a minute while Anthropic's JWKS cache refreshes.